**Finding a saved Claude Code conversation on disk**

To locate the file behind a Claude Code session, start from the directory you were working in. Replace each character of that path that isn't a letter or digit with a hyphen, and you have the project folder's name. A result longer than 200 characters is truncated to 200 and followed by a hash of the complete path, so that the filesystem accepts it. By default that folder sits under `~/.claude/projects/` and holds JSONL files named by session ID, giving the full location `~/.claude/projects/<project>/<session-id>.jsonl`.